**Per-user Claude Code data on Anthropic servers**

When a user's Claude Code data changes on Anthropic servers, the compliance activity feed (`GET /v1/compliance/activities` in the Compliance API) records it by kind of data. An update to which plugins are installed and enabled is `claude_code_user_plugins_updated`. An update to plugin marketplace selections is `claude_code_user_marketplaces_updated`. For synced settings and synced private memory, updates and deletions share a type: `claude_code_user_settings_updated` for settings and `claude_code_user_memory_updated` for memory.